**Azure side is done. What do I click in claude.ai to hook the key up for our Enterprise org?**

As an Owner or Primary Owner, open **Data and privacy** under **Organization settings** (`https://claude.ai/admin-settings/data-privacy-controls`) and find **Encryption keys**. To add the customer-managed encryption key (CMEK):

1. Click **Add key**, enter a **Display name**, and select **Azure Key Vault**.
2. Select the checkbox confirming that you have read the CMEK documentation, then click **Continue**.
3. Enter the **Vault URI**, **Key name** and **Tenant ID**, leave **Client ID** empty, and click **Add**.

This can't be undone. Claude Enterprise accepts only one key, applies it to the whole organization, and turns off or changes some features for every user.